**Q: I've written plenty of Claude Code automation by hand, and now I want to package it as a plugin. Which official skills help with that?**

Look at plugin-dev, the official plugin for plugin development. The claude-automation-recommender skills reference lists six skills in it, each with the job it is best for:

- **skill-development** is for creating new skills with proper structure.
- **hook-development** is for building hooks for automation.
- **command-development** is for creating slash commands.
- **agent-development** is for building specialized subagents.
- **mcp-integration** is for integrating MCP servers into plugins.
- **plugin-structure** is for understanding plugin architecture.

Official plugins such as plugin-dev are installed in Claude Code with `/plugin install`.